An administrator may notice that a control's recorded value and written answer are still on file in claude.ai after the organization's custom conversation retention period has passed. That is expected: the passing of that period deletes neither the fields nor the comment of a Security posture attestation, the record of the organization's standing on a security control. The other setting that might seem to remove such records, zero data retention (ZDR) for Claude Code, does not do so either, since Anthropic stores both parts under it.